**Q: I've used `/commit-push-pr` in Claude Code for ages and it used to go straight through. Now an amend or a force push isn't waved along any more. Did my permissions get reset?**

A release changed this behavior. Claude Code 2.1.229 (August 12, 2026) altered `/commit-push-pr` so that git and gh commands carrying dangerous flags are no longer auto-approved. `--force`, `--amend` and `--no-verify` are examples of such flags, and the list isn't limited to those three. An amend or a force push is exactly the kind of command affected, so what you're seeing inside `/commit-push-pr` is the intended result on 2.1.229 and later.